**After three flat rounds: reading a plateau**

Consider a Claude-powered support agent being hill-climbed, that is, changed and rescored against a fixed eval in repeated rounds. Three rounds have each reworded the same sentence of the system prompt, and the score has moved by less than the noise floor, the measured movement that chance alone can produce. The right response depends on how much the failures cost.

| What the train cases show | Response |
|---|---|
| One behavior loses more than the noise floor, and a prompt section causes it | Rewrite that section instead of adjusting a line |
| One behavior loses more than the floor because something is absent | Add the missing rule, fact or capability |
| It is unclear where the headroom lies | Try another lever, such as a tool description or an API parameter |
| No single behavior loses enough to clear the floor | Treat it as a stall: categorize the failures now, and offer more reps or cases |

The first two rows are root-cause fixes. They are judged by effect and not by the length of the diff, so a new tool, a different `effort` setting or a single added fact can be the whole repair.

The third row is exploration. It is especially acceptable early in the loop, where learning which lever has room can justify a round in place of a fourth wording of the same sentence.

In the last row, the temptation is to enlarge the patch until it looks substantial. That does not help, because the change should not be inflated to escape a stall. Categorization comes first, and the round's status message offers additional reps (repeat runs per case) or additional cases, which lower the floor.